A solutions architect is designing an admin screen for an appliance maker's support center. The screen must manage routing settings on both the agent side and the customer side, and she wonders whether one layout can serve both.

The Routing Profiles tag of the Zoom Contact Center API has 10 operations, split between two profile types: agent routing profiles and consumer routing profiles. In the Contact Center reference of the Zoom plugin for Claude (anthropics/knowledge-work-plugins), each type supports the same five actions: list, create, get, update and delete. Updates use PATCH.

The two types have separate collection paths:

```
/contact_center/agent_routing_profiles
/contact_center/consumer_routing_profiles
```

Each collection takes GET to list and POST to create, and a path with a profile ID takes GET, PATCH and DELETE. With matching actions on both sides, her screen can show the same five controls for either type.